A credit-minded analyst, Kwame, sees a distributor report healthy profit while its bank balance barely moves. He wants a layout that shows where the gap between profit and cash arises.

Step 5 (Build Cash Flow Statement) in Task 2 of the initiating-coverage skill offers one. The skill belongs to the equity-research plugin of Anthropic's financial-services repository. Its operating activities block reads:

```
OPERATING ACTIVITIES
Net Income
Adjustments:
  Depreciation & Amort.
  Stock-based comp
  Other non-cash

Changes in WC:
  Accounts Receivable
  Inventory
  Accounts Payable
  Other working capital

Cash from Operations
```

The block begins at net income. It then adjusts for depreciation and amortization, stock-based compensation and other non-cash items. Changes in working capital (WC) follow, covering accounts receivable, inventory, accounts payable and other working capital. Kwame can read each row to see which one explains the difference between net income and Cash from Operations.